**Q: Do I have to install the desktop app to use Claude?**

No. Anthropic's Claude product overview page answers this directly: the desktop app isn't required, because Claude runs on the web and on mobile, with both iOS and Android supported. You can use Claude on the web or on a phone without the desktop app at all. The desktop app is an additional option, whose role is to reach the folders and applications on your own computer. Anthropic points to its Download page for anyone who wants to explore all of the app options.